Daily aggregates are what the Claude Code Analytics API delivers: sessions, lines of code, commits, pull requests, tool acceptance counts, tokens, and estimated cost for one UTC day per query. Choose this Admin API endpoint when that granularity is enough. It returns no real-time data. If the job involves real-time monitoring, custom metrics, or alerting on Claude Code usage, consider the OpenTelemetry integration instead.